**404 on an old file ID in the new projects experience**

A 404 for a file ID in a new-projects-experience project (`is_coordinated` is `true`) is not evidence of deletion. In these claude.ai projects, every save assigns the file a fresh ID, and the Claude Enterprise Compliance API answers 404 for the one it replaced. The file may still be there under its new ID. Calling List project attachments again for the project returns the ID that is valid now.